**`content` in an MCP `ElicitResult`**

`content` holds the submitted form data in the result a Model Context Protocol (MCP) client returns for `elicitation/create` (schema version 2026-07-28). Its values match the requested schema. The field is present only when `action` is `"accept"` and the mode was `"form"`:

```json
{"action": "accept", "content": {"name": "octocat"}}
```

It is omitted for out-of-band mode responses, so accepting a URL-mode elicitation yields only the action:

```json
{"action": "accept"}
```